**An old wrapper of ours rejects anything over 200k tokens unless a beta flag is set, and it throttles big prompts separately. We use Claude Opus 4.6. Is that logic still right?**

Both rules were outdated as of March 13, 2026. On that date the 1M token context window left beta for Claude Opus 4.6 and Claude Sonnet 4.6. Requests over 200k tokens worked automatically on those two models, with no beta header and at standard pricing. The same release removed the dedicated 1M rate limits for all supported models, so an account's standard limits applied at every context length. The header change did not extend to Claude Sonnet 4.5 or Claude Sonnet 4, where the 1M window stayed in beta that day.